**Q: I'd love to speak my prompts to Claude Code rather than type them. Which key starts the dictation, and do I have to keep it held down?**

The default key is Space. When voice dictation is enabled, Claude Code makes the `voice:pushToTalk` action available in the `Chat` keybinding context, the one covering the main chat input area, and that action dictates a prompt.

Whether you hold the key or tap it depends on your `/voice` mode. The action is available when voice dictation is turned on, so enable that first. To use another key, run `/keybindings` and map a keystroke to `voice:pushToTalk` inside a block whose context is `Chat` in `~/.claude/keybindings.json`.